# A pairing session at a standalone Claude Console organization

Two engineers are wiring up the Claude Compliance API for a company whose Claude Console organization has no parent organization.

**Noor:** My call to `GET /v1/compliance/activities` comes back 403 with `permission_error`. I read that a fresh Compliance Access Key can solve that.

**Tomás:** Not for us. Without a parent organization we count as standalone, and a standalone organization can't create Compliance Access Keys. Any fix that depends on one is off the table.

**Noor:** So we have no Activity Feed at all?

**Tomás:** We can query it with a Console Admin API key, the `sk-ant-admin01-...` kind. How old is yours?

**Noor:** It predates us turning the Compliance API on.

**Tomás:** That explains the 403. An Admin API key created while the Compliance API was not enabled doesn't carry `read:compliance_activities`. We need one created while it's enabled.

**Noor:** Could the new key also pull our roles and groups?

**Tomás:** No. A key from the Admin keys page in the Claude Console can't hold `read:compliance_org_data`, which rules out organization metadata: the organizations, roles, groups, effective-settings and Security posture endpoints. The fix there is a Compliance Access Key created with that scope selected, and we can't make one.

**Noor:** Does creation time matter anywhere else?

**Tomás:** Yes, on the Safety Cases API. Requesting Safety Cases takes a Console Admin API key created while that API is available to the organization. A key made earlier gets a 403, and the remedy is to create another one once the API is available.